**When I ask the employment-legal plugin about an investigation, will I be able to trace its answer back to specific entries, or do I have to ask for that?**

You don't have to ask. The `investigation-query` skill, part of the Employment Counsel Plugin in Anthropic's claude-for-legal repository, instructs Claude to "Always cite log entry IDs in the answer." So when you ask what a witness said or where two accounts conflict, the answer is meant to point to the IDs of the investigation log entries it draws on. The fuller citation rules are in the `internal-investigation` reference skill, which `investigation-query` loads before doing substantive work.